After a data file has been uploaded with the Files API, its ID is what a Claude Managed Agents (beta) session needs in order to mount it. The request that starts the session names the file by that ID. In the C# SDK the ID, `meta.ID` here, is wrapped in a `BetaManagedAgentsFileResourceParams` and listed under `Resources` in `client.Beta.Sessions.Create`.

```csharp
var file = new BetaManagedAgentsFileResourceParams { FileID = meta.ID };
var session = await client.Beta.Sessions.Create(new()
{
    Agent = agent.ID,
    EnvironmentID = environment.ID,
    Resources = [file],
});
```